"Our contract says nothing is retained, so surely the warm-up rule is for other customers." That is the argument from an engineer on a contract-drafting product whose organization has a Legacy Zero Data Retention (ZDR) arrangement and has just created a workspace on Claude Models on Google Cloud (Anthropic managed).

The rule covers this organization too. Enterprise Frontier Safeguards (EFS), a beta feature, has an interval between saving the bucket and the selection taking effect. In that interval Sealed Safety Data might go to Anthropic-managed storage, and having Legacy ZDR does not change this.

The engineer therefore follows the same routine as everyone else: real client drafts stay out of the EFS workspace at first, and only test requests free of sensitive data go in. A made-up lease between two imaginary parties works for exercising the workspace until the bucket selection has taken effect.